**How access control works on Claude Models on Google Cloud (Anthropic managed)**

Claude Models on Google Cloud (Anthropic managed) relies on Google Cloud IAM to decide whether a caller may use an API route. The permissions belong to a Google Cloud service named `claude.googleapis.com`, and each route is guarded by one of them. When a request arrives from a caller who lacks the permission for that route, Google Cloud answers with an HTTP 403 error.

Permission names follow the short pattern `resource.verb`. In `messages.create`, the resource is messages and the verb is create. There are 74 listed permissions, and together they cover 118 routes, so a single permission can authorize several routes. The verb tells you whether a permission only reads: `get` and `list` are the read-only ones. A listed route is not guaranteed to work everywhere, because some routes might not be available to a particular organization.

Granting and checking happen in different places. An administrator grants a role on the Google Cloud project. The permission is then checked on either a workspace or the Anthropic organization.

Three predefined roles bundle the permissions, and each one contains the one before it:

1. `roles/claude.viewer`, shown as Claude Viewer
2. `roles/claude.user`, shown as Claude User, which includes all of Viewer
3. `roles/claude.admin`, shown as Claude Admin, which includes all of User

Because the roles nest, a person who holds Claude Admin gains nothing from also holding Claude User or Claude Viewer.